# ClaudeForFoundationModels 0.2.0: one breaking change and three additions

ClaudeForFoundationModels is the project kept in the `anthropics/ClaudeForFoundationModels` repository. Its version 0.2.0, released on 2026-09-09, opened the 0.2 series, and it brought both new features and a change flagged as breaking. A breaking change is one that can require adjustments from developers who were using an earlier version.

## The breaking change

The flagged item had two halves. Version 0.2.0 adopted Xcode 27 beta 5, a beta build of Xcode, and it began replaying assistant turns as the API sent them. An assistant turn is the model's side of a conversation, as opposed to the user's side. The two halves were reported together as a single entry, which appeared both as a breaking change and as a feature, and which closed issue #23.

## The additions

Three further features arrived on the same date:

- **Two Fable models.** The identifiers `claude-fable-5` and `claude-fable-5-1` were added together.
- **Server-side fallbacks.** Version 0.2.0 was the release that added them.
- **User profile attribution.** The release added attribution of requests to a user profile.

## How the pieces relate

All four items shipped under one version number. A developer on a 0.1 version who wanted only `claude-fable-5-1`, only server-side fallbacks, or only the attribution of requests to a user profile received the Xcode 27 beta 5 adoption and the new replay of assistant turns in the same upgrade. An upgrade plan motivated by any of the three additions therefore has to account for the breaking change too.